When an agent in Claude Managed Agents sent an outbound request, a credential's value could be substituted in at egress, as the request left. From June 30, 2026, developers chose the target of that substitution: only the request body, only the request headers, or both places. The choice applied to environment variable credentials kept in vaults, and the setting that held it was `injection_location`.